`browser_toolset_20260801` declares the browser use tool in a Claude API request, and the entry takes no `name`:

```json
{
  "tools": [{ "type": "browser_toolset_20260801" }]
}
```

This single entry brings a set of member tools, meaning the individual operations Claude can call on a page. Among them are `read_page`, `find`, `form_input` and `get_page_text`. A developer disables specific member tools through the `configs` field of the entry. Only the `tools` array appears above.